**Frequently asked questions about the size and shape of a hill-climbing patch**

These answers apply when a Claude-powered app is tuned against a fixed eval one round at a time, with each round's patch kept or reverted according to the score.

*Should a patch be small so that it is safe?*
Line count is the wrong yardstick, because a change is judged by its effect. The complete fix might be a single missing fact, a new tool or another `effort` setting.

*Why not just adjust the sentence that seems unclear?*
Rewording a line tends to leave the cause in place. Go to the root of the targeted behavior: rewrite the prompt section that produces it, or supply the rule or capability that is absent.

*If a root fix edits four files, is it four changes?*
No. A change is one hypothesis about why cases fail, delivered as one patch that is kept or reverted as a unit, and the number of places it touches does not matter.

*Can I add an unrelated improvement while the patch is open?*
Leave it for another round. The only time unrelated fixes travel together is a breadth pass, which covers gaps that are each too small to measure separately.

*A prompt block never seems to do anything in the transcripts. Can I delete it?*
Be careful with that inference. A transcript reveals the actions a block causes, but it does not reveal what the block prevents, or what it enables without any visible action. A removal proposal should therefore list the cases you expect to get worse as well as the ones you expect to recover.